A developer who looks after her company's Vertex AI proxy has it save full request headers for debugging. The Claude Office add-ins are about to send traffic through that proxy, and she asks what will show up in those headers.

When the Vertex AI direct connection is routed through a gateway with the manifest parameter `gcp_base_url`, the add-in sends the same headers it sends to Vertex AI: `authorization`, `content-type`, `accept` and `user-agent`. The first carries the signed-in person's Google access token as `Authorization: Bearer`.

That token is the user's Google OAuth token with the `cloud-platform` scope. The gateway should forward it to Vertex AI and should not store it. She therefore changes her debugging setup so that the `authorization` value is passed on without being saved.